`str_replace` and `insert` are commands of the Claude API text editor tool that modify files. The first replaces old text with new text, and the second adds text at a specific line number. A `str_replace` request looks like this:

```json
{
  "type": "tool_use",
  "id": "toolu_01A09q90qw90lq917835lq9",
  "name": "str_replace_based_edit_tool",
  "input": {
    "command": "str_replace",
    "path": "primes.py",
    "old_str": "for num in range(2, limit + 1)",
    "new_str": "for num in range(2, limit + 1):"
  }
}
```

The application extracts the path, old text and new text, performs the replacement and returns the result to Claude.